Marisol drives a school bus and sees several clinicians whose notes end up in her athenahealth medical record. She finds the record hard to follow and wishes she could ask questions about it in ordinary language.

The athenahealth listing on the Claude marketplace, labeled beta, addresses this. It links Claude to a person's athenahealth medical record through the athenaPatient MCP connector, and its stated purpose is to help the user better understand their health information. The listing's tagline reads "Your athenahealth records, securely connected to Claude."

To set it up, Marisol opens the athenahealth (beta) listing at claude.com/marketplace/plugins/athenahealth and selects "Add to Claude," which opens in a new tab. The athenaPatient MCP connector is the piece that joins Claude to her record.